**Q: Where does `disable_parallel_tool_use` go? Next to `model` and `max_tokens`, or on each tool definition?**

Neither. In the Claude Messages API it belongs inside the `tool_choice` object, beside `type`:

```json
{
  "tool_choice": { "type": "auto", "disable_parallel_tool_use": true }
}
```

Parallel tool use means that Claude might call several tools in one response, and it is the default. The setting above turns it off. Combined with the `auto` type, it limits Claude to at most one tool call per response. Read "at most" literally: `auto` still leaves Claude free to answer with no tool call at all, so a response can hold one `tool_use` block or none, and your code should handle both cases.